Standardization, a shared workspace and improvement on every run are what Asana wanted from its report on at-risk customer renewals. Individual leaders could probably ask Claude for a report of their own, Chief Product Officer Arnab Bose acknowledged in a September 29, 2026 Anthropic article, but he described the goal as a common report with those three qualities. He was speaking about the digest that leaders receive each morning from Asana's AI agent At-Risk Renewal.